**How can I tell whether a group came in via SCIM?**

Read `source_type` in the response from the Claude API's Get Compliance Group endpoint, `GET /v1/compliance/groups/{group_id}`. This string field records how the group was created, and it has two values: `direct` and `scim`. A group that originated through SCIM shows `scim`, as the "Engineering Team" group does in Anthropic's example response:

```json
"source_type": "scim"
```

A group created the other way reports `direct`. If your code branches on a group's origin, compare the field against those two lowercase strings.